A landscaping franchise's developer built his prompt reviewer to stay silent on anything suspicious, reasoning that no answer must mean no permission. Some of those prompts reached Claude anyway.

Under Inference hooks, available to Claude Enterprise organizations, silence is a timeout, and a timeout is a webhook failure. So are an unreachable endpoint, any status other than 200 (redirects count), and a response body that is oversized or can't be parsed. Anthropic never turns a webhook failure into a deny. The organization's failure handling setting decides instead whether the request or file is blocked or proceeds uninspected.

To refuse something, his AI security server has to say so with HTTP 200:

```json
{"action": "deny", "deny_reason": "Remove the pasted source code and try again."}
```

Whether outages block traffic is a matter for the failure handling setting, not for the server's code.